**Q: Sandbox code that submits message batches and lists models: is it at risk, or is plain inference left alone?**

Check who owns the key. In Claude Managed Agents (beta, header `managed-agents-2026-04-01`), Messages API, Message Batches API, Models API and similar requests from a `limited` cloud sandbox return 403 when the key belongs to an organization other than the session's. One case fails with your own key as well: a Messages API request that redeems a fallback credit. It returns 400 with the session's organization's key, and 400 or 403 with another organization's key. Both errors reach sandboxes in stages from December 14, 2026, so move affected calls out even if they currently succeed.